**Q: I'm new to plugins. What would I actually type once I've added Private Equity to Claude?**

The Private Equity plugin's listing in the Claude marketplace gives four sample prompts, one for each use it highlights:

- Deal Sourcing: "Source acquisition targets in the healthcare IT space with $20-50M revenue"
- IC Memo: "Draft an investment committee memo for our Series C investment in Acme Corp"
- Due Diligence: "Generate a due diligence checklist for a mid-market manufacturing acquisition"
- Portfolio Monitoring: "Build a quarterly portfolio monitoring dashboard for our Fund III companies"

Each is an ordinary sentence. The sourcing prompt names a sector and a revenue range, the memo prompt (IC stands for investment committee) names an investment, the diligence prompt describes an acquisition, and the monitoring prompt points to one fund's companies.